**Meeting minutes: should the team stay on Claude Fable 5.1 another quarter?**

Present: Tomás (engineering), Wen (finance), Adaeze (product).

**1. Time remaining.** Tomás reported that Claude Fable 5.1 is a legacy model, still available, and that Claude Fable 5.2 is the current Fable model. Retirement of Claude Fable 5.1 is not sooner than September 1, 2027. Adaeze asked where to confirm this for the team's other Claude models. Tomás pointed to "Model deprecations" at https://platform.claude.com/docs/en/about-claude/model-deprecations, a single page with the lifecycle status and retirement commitments of every Claude model.

**2. Cost.** Wen compared base prices per million tokens, input then output: $10 / $50 for Claude Fable 5.1 and $8 / $40 for Claude Fable 5.2. Her estimate left out the team's Batch API traffic, which is 50% off, and its prompt caching. She will redo it from the complete price list at https://platform.claude.com/docs/en/about-claude/pricing, which carries both batch discounts and caching rates.

**3. Background reading.** Adaeze wanted Anthropic's safety evaluations of Claude Fable 5.1 and was surprised that the link also named Claude Mythos 5.1, a model with the same capabilities that is limited to organizations verified through Anthropic's verification programs. Tomás explained that a joint system card reports the evaluations for both: https://www.anthropic.com/claude-fable-5-1-mythos-5-1-system-card. He added that the card also documents the deployment decisions for the two models.

**Actions.** Wen revises the estimate. Tomás lists retirement commitments for each model in use. Adaeze reads the system card.